**Q: I'm new to the Claude API. Is there an endpoint that lists what's been happening across my organization, and whose activity does it actually cover?**

Yes. The Compliance API has an endpoint called "Query compliance activities":

```
GET /v1/compliance/activities
```

It returns compliance activities as a paginated list, and you can filter that list by various criteria, such as activity type. The results are scoped to the authenticated *tenant*. If your organization has a parent organization, the tenant is that parent. If your organization has no parent, the tenant is your organization itself. So the word "tenant" means one of two things depending on how your organizations are arranged, and a standalone organization simply gets its own activity back.